**We call Claude through cloud providers, so I assumed compaction that keeps recent turns is only on Anthropic's own API. Correct?**

That assumption is mistaken. Keep-tail compaction, which summarizes a conversation's older turns and resends the recent ones verbatim, is in beta on all of these:

- Claude API
- Amazon Bedrock
- Amazon Bedrock (bedrock-runtime)
- Claude Platform on AWS
- Claude Models on Google Cloud (Google managed)
- Microsoft Foundry, both hosted on Anthropic and hosted on Azure

The supported models vary by platform, so check your model and platform together. Claude Opus 5.6, for example, is listed on the Claude API but not on Microsoft Foundry (hosted on Azure), while Claude Opus 5.5 is listed on every platform. The beta's name is `compact-2026-09-04`.